**Our team has a Claude Code skill that's just background notes on our conventions. It clutters the slash menu and nobody has any reason to run it. Can we hide it but still let Claude use it?**

Yes. Set `user-invocable: false` in the `SKILL.md` frontmatter, and Claude becomes the only one that can invoke the skill. Claude Code removes it from the `/` menu, and typing `/name` doesn't run it either. The field defaults to `true` and is intended for background knowledge that users shouldn't invoke directly.

```yaml
---
name: api-conventions
description: API design patterns for this codebase
user-invocable: false
---
```

Don't confuse it with `disable-model-invocation: true`, which works in the other direction and prevents Claude from loading a skill automatically.